How a corrected role reaches a user in Claude or Claude Console depends on the provisioning mode paired with Identity Provider group mappings. If the update arrives on the automatic sync cycle, or right away when someone clicks "Sync," the organization is using SCIM directory sync. If the affected user has to log out and then log in again for the role change to apply, the mode is just-in-time (JIT) provisioning.